**The "groups" Group Attribute Statement in the Okta SAML app for Claude**

A Group Attribute Statement named "groups" is what carries Okta group information to Claude when someone signs in with SAML single sign-on. It is required when an organization uses group mappings, meaning JIT or SCIM provisioning with Enable group mappings turned on. JIT creates accounts at first SSO login, and SCIM has Okta create them automatically. The statement's filter must include every Okta group that is mapped to a Claude role or seat type. If the statement is absent, sign-ins arrive with no group information and users can't be assigned a mapped role.